Scoped package names are among the clues the claude-code-setup plugin's claude-automation-recommender skill uses when choosing MCP (Model Context Protocol) servers: `@sentry/*` means Sentry MCP, and `@aws-sdk/*` means AWS MCP. Other clues come from the repository itself. Linear references or a `.linear` entry point the skill to Linear MCP, for teams tracking issues in Linear, while a remote hosted on GitHub points it to GitHub MCP.